The unprefixed ID `claude-fable-5` selects Anthropic's Claude Fable 5 on each of these platforms:

- Claude API
- Claude Platform on AWS
- Microsoft Foundry
- Claude Models on Google Cloud (Google managed)
- Claude Models on Google Cloud (Anthropic managed)

The two Amazon Bedrock listings are the exceptions, since they use IDs beginning with `anthropic.` or `global.anthropic.`.